**Which Ruby credential source carries a renewal caveat?**

Of the three credential sources that `Anthropic::Client.new` resolves without arguments, one has a stated weakness. The Ruby client uses that sign-in but never renews it, a behavior that holds through at least version 2.22.0 of the `anthropic` gem. The source in question is the profile made by the CLI command `ant auth login`. The other two sources are the environment variables `ANTHROPIC_API_KEY` and `ANTHROPIC_AUTH_TOKEN`. A developer running Claude Managed Agents sessions from Ruby on a CLI profile should check the gem version with this limit in mind.